The eleventh-hour request at a hotel chain was simple: store one more secret so that Claude could work with a new reservations vendor. The developer's onboarding script had added secrets to the same group many times, but this time it came back with status `400`:

```text
the bundle holds as many credentials as it can
```

This is the Claude Tag API error `credential_limit_exceeded`, found in `error.details.error_code`. A Bundle, the resource that holds credentials along with domain entries, plugins and repository access, has a credential limit, and this one has reached it. There are two fixes. The developer can list the Bundle's credentials and delete one before adding the new one, or add the vendor's credential to another Bundle. Deleting a credential can't be undone.

The Claude Tag API is in beta, for Claude Enterprise organizations only, and requests need `anthropic-beta: experimental-claude-tag-2026-10-21`.